A Claude API conversation that is stuck on a thinking block "bound to a different conversation" can be resumed with a request setting. A single corrected retry is not enough: each following request in the conversation must repeat both the setting and its beta header, `thinking-binding-controls-2026-08-01`. On Claude Sonnet 5.5 and Claude Haiku 5.5, thinking must be adaptive for this to work. The value to send is `"drop_block"`, in the field `thinking.block_binding.prefix_mismatch_behavior`:

```json
"thinking": {"type": "adaptive", "block_binding": {"prefix_mismatch_behavior": "drop_block"}}
```